Noor needs a short helper that tells her the biggest screenshot size her agent can send without stretching it. Anthropic's May 2026 computer use guide supplies one in Python:

```python
import math

# 1568 for 4.6 family, 2576 for Opus 4.7
MAX_LONG_EDGE = 1568

# 1.15MP for 4.6 family, 3.75MP for Opus 4.7
MAX_PIXELS = 1_150_000

def compute_max_api_fit(native_w, native_h):
    """Compute the largest resolution that fits API limits
    while preserving aspect ratio."""
    aspect = native_w / native_h

    # Compute max dimensions from pixel budget
    h_from_pixels = math.sqrt(MAX_PIXELS / aspect)
    w_from_pixels = h_from_pixels * aspect

    # Apply long edge constraint
    if native_w >= native_h:
        w = min(w_from_pixels, MAX_LONG_EDGE)
        h = w / aspect
    else:
        h = min(h_from_pixels, MAX_LONG_EDGE)
        w = h * aspect

    # Never upscale beyond native
    w = min(w, native_w)
    h = min(h, native_h)

    return int(w), int(h)
```

The function finds the aspect ratio, derives the largest height and width the pixel budget allows, caps the longer edge, refuses to upscale past native size, and returns integers. The constants shown suit the Claude 4.6 family; for Claude Opus 4.7, Noor would use 2576 and 3.75 MP. With the 4.6 values, her 2560x1600 screen yields 1356x847.